A Claude Code agent proxy credential is the record that holds secrets for the agent proxy. When a Claude Code session sends a request to an approved external service, the proxy injects the secret into that request. Every credential belongs to an agent proxy profile. The Compliance API activity feed (`GET /v1/compliance/activities`) reports events about these credentials, such as `ccr_agent_proxy_credential_created`, but those audit events carry only credential names and settings. The secret material itself never appears in them.